An HR coordinator named Grace doesn't write database code, and she asks her IT colleague what a plain-English question actually turns into once Claude handles it.

He shows her the example in the Claude Cookbook notebook "How to make SQL queries with Claude", published March 3, 2024, which uses the Anthropic Python SDK with `claude-opus-5-5`. Claude received the schema of an employees table (`id INTEGER`, `name TEXT`, `department TEXT`, `salary INTEGER`) and the question "What are the names and salaries of employees in the Engineering department?" It generated:

```sql
SELECT name, salary
FROM EMPLOYEES
WHERE department = 'Engineering';
```

The query selects the two columns the question asked about and filters on the department value. When the notebook ran it against the SQLite test database, it printed `('Jane Smith', 75000)` and `('Emily Brown', 80000)`, the two Engineering rows in the sample data.